# Deleting under throttling and uncertainty in the Compliance API

Two operations in Claude Platform's Compliance API get special treatment when their target belongs to the new projects experience:

```text
DELETE /v1/compliance/apps/projects/{project_id}
DELETE /v1/compliance/apps/chats/files/{claude_file_id}
```

The first removes a project in that experience, and the second removes one of its files. Each call counts against the shared limit of 600 requests per minute per parent organization, like any other Compliance API request. Each also counts against a separate delete budget, likewise keyed to the parent organization. Room under the shared limit therefore does not guarantee that a delete is accepted.

When the delete budget runs out, the response is a 429 whose `retry-after` header is `1`. The value is a lower bound on the wait. A client waits the second, tries again, and turns to exponential backoff if it is refused once more. The remote session endpoints' second request budget signals in the same manner, so one piece of backoff code can serve both.

A 503 on these deletes poses a different problem, which is knowing what took place. The answer turns on `error.details.error_code`:

- **No code.** The delete might have finished, or might have run only in part. The caller is in the position of someone whose request timed out, and retries accordingly.
- **`deletion_not_run`, with the header `x-should-retry: false`.** This response is excluded from the routine backoff retry that most 503s receive.
- **`organization_data_location_unknown`.** This one is excluded as well.

A delete client thus has to parse the error body of a 503 before choosing a path, because the status code alone covers all three outcomes.